**Q: Deleting constraints by hand feels lossy. In Python, can they survive somewhere when the Claude API doesn't support them?**

They can move into the field descriptions. `transform_schema()`, from the `anthropic` Python package, takes constraints that the Claude API doesn't support for structured outputs and relocates them there. Give it either a JSON schema or a Pydantic model.

```python
from anthropic import transform_schema

schema = transform_schema(original_schema)
output_config = {"format": {"type": "json_schema", "schema": schema}}
```

Calling it sends nothing to Claude. That separates it from `client.messages.parse()`: `transform_schema()` hands the transformed schema back to you, so you can edit it if needed and then include it in your own request.